A credit analyst preparing a loan review fears missing a change to the terms that is buried in an attachment. She wonders whether a model can trace every revision and spot where a borrower's public paperwork contradicts the contract. An unnamed customer quoted on Anthropic's AI agents solutions page described a test of this work, naming a credit committee review as an example of a long, multi-step task for Claude Opus 5.6. In one of the customer's eval tasks, "from a one-line prompt, Opus 5.6 read a loan's full amendment chain, including an amendment filed only as an exhibit." The customer added: "It caught where the company's filings disagreed with the credit agreement, details Opus 5.5 missed." The comparison between Claude Opus 5.6 and Opus 5.5 comes from that single evaluation task, as the customer reported it.